**CARTO in the Claude marketplace**

CARTO is listed in the Claude marketplace under the tagline "The Agentic GIS Platform" (GIS stands for geographic information system). It brings three kinds of capability to enterprise teams: spatial analysis, visualization, and geospatial application development. According to CARTO's listing, its Agentic GIS platform makes these capabilities available through the AI tools that an organization already uses. The listing page has an "Add to Claude" link.